The Project Artifact plugin is started with a slash command followed by a project name:

```
/project-artifact my-project
```

The user points it at the project's sources, such as repos, docs and trackers. From there the plugin gathers context, generates a self-contained HTML status page, and publishes that page as a private artifact on claude.ai.